What a customer and Claude say to each other is not stored in the record that identifies that customer's Claude API traffic. The record has a narrow scope: it contains the details the platform chose to send about the end customer, along with any program status or enforcement status. Those statuses are set by Anthropic. On Claude Platform, this record is called a user profile.